# Decision guide: which way to get the claude-api skill

The `claude-api` skill is an open-source Agent Skill that supplies Claude with current reference material for the Messages API and Claude Managed Agents (beta). There are three ways to obtain it.

**You work in Claude Code and simply want to use it.** Install nothing, because the skill is bundled. It activates automatically if your project imports an Anthropic SDK or if you ask Claude to help build with the Claude API. To call it explicitly, type:

```text
/claude-api
```

**You work in another environment that supports Agent Skills.** The skill's source lives in the Anthropic skills repository at github.com/anthropics/skills, and `npx` installs it from there:

```bash
npx skills add https://github.com/anthropics/skills --skill claude-api
```

**You want it as a Claude Code plugin.** Give Claude Code this request:

```text
Install the claude-api plugin from the anthropics/skills plugin marketplace
```

The manual route takes two commands. The first adds the marketplace and the second installs the plugin from it:

```text
/plugin marketplace add anthropics/skills
/plugin install claude-api@anthropic-agent-skills
```

Note that the names differ: the marketplace is added as `anthropics/skills`, while the install command uses the suffix `@anthropic-agent-skills`.

**Check your language as well.** Seven languages receive Messages API SDK, tool runner (beta) and Managed Agents (beta) coverage: Python, TypeScript, C#, Go, Java, PHP and Ruby. A team that scripts its calls in cURL gets Messages API and Managed Agents (beta) material, with the tool runner not applicable.